**Claude Code plugins on claude.ai and in Cowork**

A Claude Code plugin folder, the directory that holds a `plugin.json` manifest and components such as skills, agents, hooks, and MCP servers, is not limited to Claude Code. The same folder installs on claude.ai and in Cowork. The limitation is that some components are Claude Code-only, so those surfaces load a different subset of the plugin. Anthropic's component support table lists which components load on each surface.